A camping-gear rental company runs its booking assistant on Claude. Its one security engineer already gets alerts when people edit security sign-offs, but she also wants a ticket whenever a sign-off stops applying with no person involved.

Claude Platform's sample Security posture detection rules include this case. With the Compliance API enabled and Activity Feed activities stored in her security information and event management (SIEM) system, she adapts this query, which is written in no particular query language:

```sql
type == "org_security_control_attestation_updated"
AND action == "lapsed"
```

Each match is an attestation (a sign-off on a security control) that ended automatically, because the control's check result or current value differs from the one it was saved on. The ticket should ask someone to review the control that the activity names. A `lapsed` activity can come late, so she selects by the time she stored it, not `created_at`.